**Q: Our EFS bucket came from a Terraform file. To cut Anthropic's access, do I tear down everything in that folder?**

No. Remove only the bucket's roles and their policies, so that you keep your data. For an Amazon S3 bucket used with Enterprise Frontier Safeguards (EFS, in beta), the Terraform file's header contains a removal command. Run it in the folder that holds that file, with the region and the values you used at setup. A later apply creates the roles again, so be careful about applying in that folder afterward. This is the last step in retiring a bucket: hold off until the storage destination's delete finishes or your Anthropic account team tells you to proceed.